Thinking mode in Claude Code could be invoked with plain words starting in version 0.2.44. Users asked Claude to make a plan by saying 'think', 'think harder' or 'ultrathink'. Claude Code is Anthropic's agentic coding tool for the terminal. Later releases built on this: 0.2.102 improved thinking triggering reliability, and 1.0.8 added support for triggering thinking in non-English languages.